Switching a Claude Messages API request from standard to faster inference does not change whether zero data retention (ZDR) applies to it. The endpoint stays the same at either speed, so the `speed` value has no effect on ZDR. One condition remains: Covered Models are subject to restrictions. Within that limit, the faster option, fast mode, is ZDR eligible.